Claude Design, Claude Slides, and Claude Docs, three of the five tools in Anthropic's Claude Artifacts, are included in every Claude plan, and that covers the Free plan. The remaining two tools have narrower availability. Claude Dashboards is in beta on paid plans, and Claude Motion is in beta on Team and Enterprise plans.